Every spring an appliance-parts retailer regenerates its product descriptions, about 90K tokens of text, and the job on Claude Haiku 4.5 has to be run in two halves that a script glues together. The developer would like a single response and wants to stay with a Haiku model.

The ceiling comes from the model. Claude Haiku 4.5 (`claude-haiku-4-5`) has a max output, the most tokens it can write in one response, of 64K. Its context window is 200K tokens. A workload that needs more than either figure is beyond this model.

Claude Haiku 5.5 (`claude-haiku-5-5`) has a 128K max output and a 1M context window, so 90K tokens of output is within its limit. The Models API on Claude Platform reports the live values, shown here with a Python SDK `client`:

```python
m = client.models.retrieve("claude-haiku-5-5")
m.max_tokens        # max output tokens
m.max_input_tokens  # context window
```